**Why won't Claude follow through on my inventory lookup?**

*Hi all! My stock tool returns the counts plus a line I added: "Now list the items to reorder." Claude balks instead of doing it. Did I break the schema somehow?*

The schema probably isn't the issue. When Claude refuses to act on a tool result, or asks the user to confirm instructions that came from one, the likely cause is that your own instructions are traveling inside the `tool_result` content. Your reorder line is exactly that. Claude is trained to regard instructions in tool results as potentially untrusted third-party content, so it flags the line as possible prompt injection, meaning commands slipped in through data. Return only the counts in the `tool_result`, and send the reorder request in a `user` turn after that block.